**Choosing the right organization ID for a customer's EFS key**

A platform on Claude Platform may have an internal organization as well as the one through which customer traffic runs. When a customer creates their own key for Enterprise Frontier Safeguards (EFS), the traffic-carrying organization is the one whose ID they need. Look it up on the Claude Console's organization settings page and drop `org_` from the front, so that just the UUID remains. That bare UUID replaces every `<ORGANIZATION_UUID>` in the key instructions, `customer-key-setup.md`, before they go to the customer.